Why would deleting instructions make a refund assistant more accurate? A QA analyst at a travel booking company asks this after a colleague proposes cleaning up old prompts. Anthropic's article "Reducing cost and improving performance with Claude Platform" gives three reasons from its Opus 5.5 customer support test, where running `/claude-api prompt-audit` in Claude Code raised accuracy by around 2 percentage points. First, a retired thinking setting had made the API reject every routing request outright. Second, contradictory refund rules had led Opus 5.5 to withhold four refunds it owed while it asked the customer to confirm. Third, a manual scratchpad had collided with Opus 5.5's built-in thinking: on three tickets the model wrote the tool call inside its reasoning and never executed it. The audit removed these planted problems from the prompts.